Files synced with `ant apply` are the preferred way to define any Claude Managed Agents agent or environment that a person maintains. An agent is the persisted, versioned configuration (model, system prompt, tools) that sessions reference by ID, and an environment is the template for provisioning the container where tools execute. Both are written as version-controlled files, and the `ant` CLI syncs them. This is a recommendation with an exception: the SDK call `agents.create()` is the in-code equivalent for agents, and it is the one to use when provisioning has to happen programmatically.